**I'm new to evals. What I want to check is fuzzy, like whether the reply explains its reasoning. A regex can't do that, so what can?**

An `llm` grader can. In Claude Code's `claude plugin eval`, this grader hands a rubric to a judge model, which votes three times. The grader passes when at least two of the three votes are PASS.

It takes `criteria`, which is the rubric, and `focus`, which selects what the judge sees. If you write the grader as a `.md` file under `graders/`, the file body serves as the criteria:

```markdown
---
type: llm
focus: last_message
---
The reply names the failing test and explains why it failed.
```

For a grader listed in `case.yaml`, put the rubric in `criteria`. Judging uses real model calls billed to your plan or API account.